**Q: A colleague told me the Alpha Vantage MCP Server can bring in what management said on an earnings call, and also show insider trades. Is she correct?**

She is. The Alpha Vantage MCP Server, available in the Claude marketplace, can ingest earnings call transcripts and monitor insider transactions. It can monitor institutional holdings as well. For scheduled events, it tracks earnings calendars and IPO (initial public offering) calendars. It also lets you review stock splits and dividends, so a single server handles transcripts, ownership activity, event calendars and those corporate actions.